A Chattermill account is what a user signs in with when using the Chattermill MCP server. That server is not listed alone: it is packaged together with the chattermill-best-practices skill. The package that includes both the server and the skill is the Chattermill plugin, found in the Claude marketplace and described as connecting an AI agent to Chattermill customer feedback.